**Q: I just cloned my team's repo. Its `.mcp.json` has `${ROOMS_API_KEY}` where I expected a key. Should I paste my key over that?**

Leave the file as it is. `.mcp.json` is the shared file in which Claude Code keeps the project's MCP servers, and anyone who clones the repository can read it. `${ROOMS_API_KEY}` refers to an environment variable, and every teammate supplies a personal API key through that variable. Set it in your shell first, then start Claude Code:

```bash
export ROOMS_API_KEY=YOUR_KEY
claude
```

Replace `YOUR_KEY` with your real key. The order matters: Claude Code substitutes the variable's value when the session starts, so the variable has to be set before you run `claude`.